# How to start and stop a virtual camera with the Zoom Video SDK for Windows

The partner-built Zoom plugin in the anthropics/knowledge-work-plugins repository has a Windows Video SDK skill, and its "Send Raw Video" example shows how to inject custom frames into a session as a virtual camera. The frames come from `VideoSource`, the example's own class, which implements the SDK interface `IZoomVideoSDKVideoSource`.

1. Ask the SDK object, named `sdk` in the example, for its video helper with `getVideoHelper()`. Return at once if the pointer is null.
2. Create a `VideoSource` and pass it to `setExternalVideoSource()`.
3. Compare the result with `ZoomVideoSDKErrors_Success`, and on any other value print the error and return.
4. Call `startVideo()`. This call is required, and it triggers the `onStartSend` callback of the video source.

```cpp
void StartVirtualCamera() {
    IZoomVideoSDKVideoHelper* videoHelper = sdk->getVideoHelper();
    if (!videoHelper) return;

    VideoSource* videoSource = new VideoSource();

    ZoomVideoSDKErrors err = videoHelper->setExternalVideoSource(videoSource);
    if (err != ZoomVideoSDKErrors_Success) {
        std::cout << "setExternalVideoSource failed: " << err << std::endl;
        return;
    }

    videoHelper->startVideo();
}
```

Step 4 also appears among the example's common issues. When the custom video does not show, the cause it names is that `startVideo()` was not called after the video source was set.

Turning the virtual camera off takes a shorter function. `StopVirtualCamera()` fetches the helper from `sdk->getVideoHelper()` again and calls `stopVideo()` only when the pointer is not null.

```cpp
void StopVirtualCamera() {
    IZoomVideoSDKVideoHelper* videoHelper = sdk->getVideoHelper();
    if (videoHelper) {
        videoHelper->stopVideo();
    }
}
```